Groupings on `GET /v1/organizations/analytics/cost`, in Claude Platform's Usage and Cost Analytics API, each expose a different part of spend. `token_type` shows the prompt cache split in money terms. Adding `service_tier` reveals which traffic already uses batch processing, a split that Claude Enterprise organizations cannot make. Under `cost_type`, the charges `web_search`, `code_execution` and `session_usage` arrive as their own rows.

```
GET /v1/organizations/analytics/cost
  group_by[]=cost_type
  group_by[]=token_type
  group_by[]=service_tier
```